**A Bash hook that can deny a Monitor command but not approve it**

From Claude Code v2.1.314, shell commands launched through the Monitor tool pass through hooks written for Bash. The hook keeps two powers over such a command: denying it, and making Claude Code ask the user. Approving it with `allow` or rewriting it with `updatedInput` does nothing. This applies to `PreToolUse` and `PermissionRequest` hooks that have a `Bash` matcher, a category that includes `Bash`, `^Bash$`, `Bash.*` and `Bash|PowerShell`.